**Q: I came across Sumsub in the Claude marketplace. What is it for?**

Sumsub's listing in the Claude marketplace on claude.com carries the tagline "Verify identities, businesses, and prevent fraud." The integration brings compliance operations into Claude, and it does so by connecting to your own Sumsub account. Once that connection exists, you handle verification work by talking to Claude in plain language. The listing page has an "Add to Claude" link, and Sumsub presents the integration as a way to turn full-cycle verification into an AI-powered workflow carried out through conversation.